**Q: My understanding is that even with Anthropic's code execution tool, Claude just writes an analysis script and I still have to run it myself. Correct?**

No. The code execution tool on the Anthropic API, announced on May 22, 2025 among the beta features Anthropic paired with Claude Opus 4 and Sonnet 4, runs Python code in a sandboxed environment. Anthropic says that with it Claude can load datasets, generate exploratory charts, identify patterns and iteratively refine its outputs based on the execution results, all within a single interaction. According to Anthropic, this lets Claude handle complex analytical tasks end-to-end rather than only suggesting code for the developer to run separately.